**Q: A teammate wrote `max_items = 0` on our `anthropic_rate_limits` data source. That fetches nothing, doesn't it?**

It does the opposite. In the Anthropic Terraform provider, `max_items` is an optional number argument of `anthropic_rate_limits` that sets the maximum number of items to fetch, and a value of 0 means that all items are fetched. Leaving the argument unset has the same effect, so your teammate's block reads every matching rate-limit entry.

To cap the result, give `max_items` the largest number of entries you want:

```hcl
data "anthropic_rate_limits" "capped" {
  max_items = 5
}
```

That configuration fetches at most five entries into the `items` list.